**Q:** I'm writing up a feature comparison for my team. What goes in the zero data retention column for Claude Managed Agents, and how long does session history stick around?

**A:** Write "not eligible," with one footnote. Claude Managed Agents (beta) is not eligible for zero data retention (ZDR). The exception is self-hosted Managed Agents under Legacy ZDR.

On history, a Managed Agents session is a stateful resource. Its transcript persists until you delete it, so finishing a task does not remove the record. If your team wants old transcripts gone, deleting them is a step that you have to take yourself.